A carpenter named Dele wants to train four days a week through the spring, but he has no plan and no wish to type one into his phone exercise by exercise. He already keeps his gym log in Hevy, a mobile app for tracking workouts.

The Hevy listing in the Claude marketplace, at claude.com/marketplace/plugins/hevy, covers this case. After choosing "Add to Claude", a user can ask Claude to build workout routines and training programs and save them directly to the user's Hevy account. Hevy's listing gives an example request: "Build me a 4-day split to get jacked this summer in Hevy". Dele can send that prompt, or word his own, and Claude saves the resulting program into his Hevy account.